Months ago, Hana chased a slow start-up by switching off every plugin in one go with `claude plugin disable --all`. She re-enabled the ones she had installed herself, yet something that ships with Claude Code still seems to be missing.

An earlier run of that command could turn off built-in plugins as well. Claude Code 2.1.353 (December 18, 2026) changed `claude plugin disable --all` so that it leaves alone the built-in plugins that are on by default. A plugin that an older run had switched off needs to be enabled by hand, with its name in place of `<name>`:

```bash
claude plugin enable cc-plugin-<name>@builtin
```

The next time she troubleshoots with `claude plugin disable --all`, the default-on built-in plugins will not be touched by it.